An administrator who deploys an MCP server to Claude Desktop on 3P users may want its search tool available while its document-deleting tool stays off limits. Permissions can be set tool by tool, each to `allow`, `ask`, or `blocked`. This step is optional, and the rules go in the managed server entry's `toolPolicy`:

```json
"toolPolicy": { "search": "allow", "delete_document": "blocked" }
```